Anthropic's Helm chart steps for the Claude Enterprise MCP tunnel stack produce a reference deployment on Kubernetes. The stack's pods each run the tunnel client and the proxy that routes to your MCP servers. Adapting this deployment to your organization's security requirements is your responsibility as the engineer who deploys it.